Priya reviews repositories before her platform team adopts them. While browsing Anthropic's GitHub repository `anthropics/oncall-kit`, she opened `test-fixtures/corpus/threads/INC-2040.md` and saw what looked like a chat log about a failed rollback. She wondered whether a real outage had been published there.

It had not. The heading settles it:

```
# INC-2040 — 2026-06-20 (FICTIONAL — test fixture)
```

The file is a made-up incident thread, and its people, dates and details are not real events. It walks through the shape of an incident: `alerts-bot` reports `deploy-error-rate` firing at 22:45, the invented responder Dan Kovac compares the release with the previous one and checks canary results, names the root cause ("rollback itself failed: schema already migrated"), records the fix as "fixed-forward", and resolves at +57m with metrics back to baseline. Priya can read it as sample test data.